# Pull Request Description: Reorder the Prompt, Then Enable Claude API Prompt Caching

**What this changes**

Our help-desk bot sends the Claude API a long set of support guidelines on every request. This PR restructures the prompt for prompt caching, which reuses a byte-identical prefix up to a breakpoint marked with `cache_control`.

**Commit 1: reorder content**

The builder used to put the details of the customer's session in front of the guidelines. That is now reversed. The guidelines never change, so they come early, ahead of any breakpoint, and form a global prefix shared by all requests. Session details follow that prefix, where they can be cached per session.

**Commit 2: place the breakpoint at the stability boundary**

With the rendered order now matching the stability order, markers go where stable content gives way to less stable content. `system` is an array of text blocks holding only the shared guidelines, and its last block is marked:

```json
"system": [
  {"type": "text", "text": "<large shared prompt>", "cache_control": {"type": "ephemeral"}}
]
```

**Commit 3: audit for silent invalidators**

After placing the marker, I went through the builder looking for anything that could alter the prefix unnoticed. A random ID was being concatenated into the guidelines, and it has been removed.

**Why the commits are in this order**

Commit 2 would have achieved nothing alone. Adding `cache_control` markers does not repair a prompt whose ordering is wrong, whereas a correctly ordered prompt gets most caching for free.

**For reviewers**

Please check that nothing session-specific remains in `system` ahead of the marker.